**A limited feature doesn't lend its label**

Alongside a recap whose instructions only you write, an app offers a chat where customers ask Claude anything. The limits on the recap say nothing about the chat, which customers can still steer in their own words. Each way of using Claude has to be judged separately. On Claude Platform, the fixed recap comes out as a non-promptable offering, and the open chat in the same app comes out as a promptable one.